**Review comments on a research assistant's tool setup (Anthropic Go SDK)**

The change under review adds tools to a Go service that calls the Claude API. These lines drew comments:

```go
search := anthropic.ToolSearchToolBm25_20251119Param{}
fetch := anthropic.WebFetchTool20260318Param{}
// result handling
case anthropic.BashCodeExecutionToolResultBlock:
```

**On `search`.** An empty literal suits most Anthropic-defined tools, but the tool-search params are the exception. Their `Type` is a string enum that has to be set. Please write `Type: anthropic.ToolSearchToolBm25_20251119TypeToolSearchToolBm25_20251119`. If we switch to regex matching later, `ToolSearchToolRegex20251119Param` needs `anthropic.ToolSearchToolRegex20251119TypeToolSearchToolRegex20251119`.

**On `fetch`.** The description says fetches should skip the cache. The web fetch struct has a setting for that:

```go
fetch := anthropic.WebFetchTool20260318Param{UseCache: anthropic.Bool(false)}
```

**On the result handling.** The request includes code execution and also web search at the `20260318` version. Web search from `web_search_20260209` onward lists code execution in its `AllowedCallers` by default. When another tool does that, code execution output can arrive as a `CodeExecutionToolResultBlock`, which this switch ignores. Add a case for it. It offers the same `Content.Stderr` and `Content.ReturnCode`, and it has `Content.Stdout` except when the result is encrypted.

**On the planned follow-up.** The description mentions adding the advisor tool to the existing `client.Messages.New` call. The advisor is `BetaAdvisorTool20260301Param`, which belongs to the beta namespace, so that request has to go through `client.Beta.Messages.New`.